**Architecture question: is an Asana AI Teammate one model doing everything, or several agents?**

Several. Asana AI Teammates, which launched on Claude Opus 4.6 and Claude Managed Agents, has a multi-agent architecture in which different models handle different tasks. Arnab Bose, Asana's Chief Product Officer, named the top-level agent, which coordinates a Teammate's efforts, as the most important one. In Asana's evaluation of available models, he said, Claude stood out in that role for the quality of its reasoning, especially about nuanced, context-rich work scenarios. Beneath the top-level agent are subagents, and Asana runs different Claude models in them. Bose told Anthropic that this lets Asana optimize for speed, for reasoning power or for a balance between the two.